**Fetching a page is read-only, so why would I restrict `web_fetch` in Claude Managed Agents? And is that only needed for unrestricted environments?**

A fetch can send data as well as retrieve it: any URL the agent fetches can carry information to the site it points to. For that reason, `allowed_domains` on `web_fetch`, the tool's list of permitted sites, counts as a security control in Managed Agents (beta). Put only the sites the agent needs on it.

The recommendation covers every type of environment: `limited`, `unrestricted`, and self-hosted sandboxes. In each, set `allowed_domains` on both `web_fetch` and `web_search`. The field is `allowedDomains` in Java and PHP, and `AllowedDomains` in C# and Go.